A location is mandatory, and a project is conditionally mandatory, when a self-hosted Claude Managed Agents server runs with `inference.provider` set to `vertex`. You can leave out the Google Cloud project if the server's Google credential already names one. No such exception covers the Agent Platform location. Put the location in `inference.region` (`CMA_INFERENCE__REGION`) and, where the credential carries no project, put the project in `inference.project_id` (`CMA_INFERENCE__PROJECT_ID`).